Tomasz, a data engineer, is writing a shell script that needs the bare names of local branches whose remote copies were deleted. His first attempt picks up the symbols at the start of some lines, and he wants a version that copes with them.

The `clean_gone` command in the commit-commands plugin (anthropics/claude-plugins-official) uses this pipeline:

```bash
git branch -v | grep '\[gone\]' | sed 's/^[+* ]//' | awk '{print $1}' | while read branch; do
```

`grep` keeps only the lines marked [gone]. `sed` strips a leading '+', '*' or space, where '+' marks a branch with an associated worktree. `awk` then prints the first field, which is the branch name, and each name is fed to the `while read branch` loop. Because the prefix is removed before the name is read, the same loop handles regular branches and worktree branches alike.